**Where does `user_message_uuid` show up when streaming with the Agent SDK, and why can't I find it in Python?**

When partial messages are enabled in the Claude Agent SDK, Claude Code sets `user_message_uuid` at two points, and only under certain conditions. The first is the turn's first stream event that isn't a ping. It sets the field again when the message that the turn is answering changes. Because those are the points where it is set, don't write code that expects it on every event. As for Python, you aren't missing an import: the Python `StreamEvent` class doesn't expose `user_message_uuid` at all, so you can't read it from Python stream events.